**If I email a document I worked on with Claude for M365, does my chat go with it? Can anyone tell I used Claude?**

The values the add-in writes carry none of your chat, but the file does show that the add-in was used with it. Apart from the edits you ask for, Claude for M365 writes up to two add-in settings in Excel, PowerPoint, or Word: `claude.fileId`, a random file identifier, and `Office.AutoShowTaskpaneWithDocument`, which asks Office to open the task pane. Claude for Word can add `claude.trackingSwitchedOn` when it turns on Track Changes for a batch of suggestions. None of them holds user information or conversation content. Office stores them in the file with a reference to the add-in, so they travel with a shared document.